Input limits for the tool search tool in the Claude API apply to the catalog and to the search text. The catalog consists of deferred tools, the definitions marked `defer_loading: true` so that they load only when discovered, and each request can hold a maximum of 10,000 of them. The search text depends on the style of search: a regex pattern can be at most 200 characters long, and a BM25 query at most 500 characters.